**Decision guide: output choices in the clinical-note-extract skill**

The clinical-note-extract skill in Anthropic's anthropics/healthcare repository extracts schema-defined fields from clinical notes, validates them, and reports the results. Four questions settle how the output is shaped.

**Did the user name FHIR as the target?**
If so, the skill has Claude offer an export of the validated records as FHIR resources. If not, the output stays as flat records, which are the default.

**Whose finding is it?**
Every finding has an `experiencer` axis with the values patient, family_member or other. A finding about the patient becomes a `Condition`. Whenever `experiencer != patient`, the correct destination is `FamilyMemberHistory.condition` instead.

**Is the finding hypothetical?**
The `temporality` axis can be current, historical or hypothetical. According to the skill, FHIR has no native field for `temporality: hypothetical`. That leaves two options in the export: omit it, or represent it with a `RiskAssessment` resource.

**Is a connector missing?**
A schema field can carry a `check` that says how it is validated, and the `check.via` value identifies which connector answers a terminology lookup. Connectors for the `check.via` values named in the schema are the skill's prerequisites. The absence of one is no reason to stop, because extraction proceeds anyway. Fields that depended on that connector remain unvalidated, and the report lists them by name so that the gap is visible to the user.